When a Claude Messages API request moves from Amazon Bedrock to Microsoft Foundry, the model identifier changes form. The Bedrock example sends `"model": "anthropic.claude-opus-5-5"`, while the Foundry example drops the `anthropic.` prefix. On both platforms the identifier lives in the JSON request body. For Foundry, the body field reads:

```json
"model": "claude-opus-5-5"
```